**Short-lived token for plugin archive downloads in Claude Code?**

Our download credential expires, so hardcoding it in the marketplace entry's `headers` won't last. Options?

**Answer:** Use `headersHelper` on the plugin entry in `marketplace.json`. It's a string naming a command, and that command prints the entry's archive-download headers as one JSON object. It exists for credentials that expire.

```json
"strict": false,
"headersHelper": "print-archive-headers"
```

Here `print-archive-headers` stands for a command you supply, with output shaped like `{"Authorization": "Bearer <token>"}`. Two conditions apply. The same entry must set `"strict": false`, and you have to write that explicitly because `strict` defaults to `true`. Users also need Claude Code v2.1.238 or later.